Listeners of a music-streaming service can comment on shared playlists. The team needs only two outcomes, show or hide, plus a reason whenever a comment is hidden. The Python function `moderate_message` in Anthropic's content moderation guide takes this binary approach. Claude sets a Boolean `"violation"` field, and for a violation it also supplies the violated `"categories"` and an `"explanation"` of why the comment is unsafe.

```python
import json
import anthropic

client = anthropic.Anthropic()

def moderate_message(message, unsafe_categories):
    unsafe_category_str = "\n".join(unsafe_categories)
    assessment_prompt = f"""
    Determine whether the following message warrants moderation,
    based on the unsafe categories outlined below.

    Message:
    <message>{message}</message>

    Unsafe Categories:
    <categories>
    {unsafe_category_str}
    </categories>

    Respond with ONLY a JSON object, using the format below:
    {{
    "violation": <Boolean field denoting whether the message should be moderated>,
    "categories": [Comma-separated list of violated categories],
    "explanation": [Optional. Only include if there is a violation.]
    }}
Do not include markdown formatting or code fences in your response."""

    response = client.messages.create(
        model="claude-haiku-4-5-20251001",
        max_tokens=200,
        messages=[{"role": "user", "content": assessment_prompt}],
    )
    text_block = next(block for block in response.content if block.type == "text")
    assessment = json.loads(text_block.text)

    contains_violation = assessment["violation"]
    violated_categories = assessment.get("categories", []) if contains_violation else []
    explanation = assessment.get("explanation") if contains_violation else None
    return contains_violation, violated_categories, explanation
```

For a clean comment, the second and third return values default to `[]` and `None`.